The `rubric` field of a `user.define_outcome` event in Claude Managed Agents (beta) holds the grader's criteria and accepts two forms. The `text` form carries the rubric inline and is fine for a notebook. The `file` form references a rubric uploaded once through the Files API; it suits production because the rubric becomes reusable across sessions and reviewable like code. Both shapes in Python:

```python
{"type": "text", "content": ...}   # inline rubric
{"type": "file", "file_id": ...}   # rubric uploaded via the Files API
```